A florist-delivery network plans a job that compares its HR system with the member list of its Claude Console organization and makes the two match. Two of the organization's admins are outside consultants who don't appear in HR at all.

Scripts that copy members and roles from an identity provider or HR system carry a specific risk with the Admin API. If the script's credential can manage admins, the script can remove admins (`DELETE /v1/organizations/users/{user_id}`) or take away their admin role (`POST /v1/organizations/users/{user_id}`).

The credential decides the exposure. An admin's access token from signing in with the `ant` CLI can manage admins. An API key can only when the exception for API keys is on. An `org:admin` token from a federation rule cannot. Before the first run, the developer checks how the script treats admins such as those consultants.